**How can I verify `cited_text` against what I sent?**

*I'm writing a test for our Claude Messages API integration and want an exact rule for what this field should contain when a citation covers two blocks.*

The rule is a slice. In a `search_result_location` citation, which is what Claude returns when citing a `search_result` block, `cited_text` is the full text of the cited block or blocks, concatenated. It equals the contents of `content[start_block_index:end_block_index]` joined together, where `content` is the array of text blocks in the cited search result. For a citation with `start_block_index` 0 and `end_block_index` 2, expect the whole text of blocks 0 and 1, since the end index is exclusive. Use `search_result_index` to pick which search result's `content` array to slice.